A product manager at a small app company sees new registrations jump overnight. She has just linked Claude to her fraud prevention data and is unsure how to phrase a first question.

The listing for the Fingerprint connector, which links Claude to Fingerprint's device intelligence platform, suggests four prompts to try:

- "Show me bot traffic from the last hour."
- "Is this signup spike part of a coordinated operation?"
- "Who are my most suspicious visitors and why?"
- "Help me implement Fingerprint to protect my site."

The second prompt matches her situation directly. The first and third also ask about traffic and visitors, while the fourth asks for implementation help. All four are plain sentences, because the connector is meant for querying Fingerprint data conversationally.